# Design note: Claude Desktop for a mixed macOS and Windows fleet

**Scope.** Developers on a Team plan will use Claude Code through the Code tab of Claude Desktop. This note records the choices for installation, sign-in, firewall rules, and the model provider.

**Installation.** Each platform has its own enterprise path. The macOS machines receive the `.pkg` installer through our mobile device management (MDM) tool. The Windows machines receive the MSIX package, for which silent installation is among the enterprise deployment options.

**Sign-in.** Requiring single sign-on (SSO) for all users is open to Team and Enterprise organizations, and we will turn it on. SAML configuration is described in the Help Center article "Setting up SSO", and OIDC setup is covered in the Claude Enterprise Administrator Guide.

**Firewall.** Desktop loads application code and user content from Anthropic CDN hosts. We adopt the broad list, which pairs four domains with their wildcards: `anthropic.com` and `*.anthropic.com`, `claude.ai` and `*.claude.ai`, `claude.com` and `*.claude.com`, `claude.app` and `*.claude.app`. Two wildcard-only entries complete it: `*.claudeusercontent.com` and `*.claudemcpcontent.com`. This list covers Anthropic hosts alone, so the third-party hosts for browser checks (`hcaptcha.com`, `*.hcaptcha.com`, `challenges.cloudflare.com`) and the third-party hosts that SSO needs are separate entries.

**Model provider.** Developers will work in local and SSH sessions. Both kinds send conversations and code context to the model provider that the deployment configures. We configure no other provider, so the default applies and that data goes to Anthropic's API.